**`client.beta.organization.analytics.cost.list` grouped by tag (Python)**

This Python SDK method lists cost rows from the Usage and Cost Analytics API. Grouped by `tags.claude_apps[cost_code]`, it covers projects, chats and sessions, a beta report for eligible Claude Enterprise organizations. Set `ANTHROPIC_API_KEY` to your Analytics API key. The request below covers December 2026, reads each value from `row.group.tags` and prints `row.cost.amount` in cents.

```python
client = anthropic.Anthropic()

rows = client.beta.organization.analytics.cost.list(
    starting_at="2026-12-01T00:00:00Z",
    ending_at="2027-01-01T00:00:00Z",
    group_by=["tags.claude_apps[cost_code]"],
    limit=1000,
)

for row in rows:
    tags = row.group.tags or {}
    cost_code = tags.get("claude_apps", {}).get("cost_code")
    print(f"{cost_code}: {row.cost.amount} cents")
```